After each supplier lookup, a restaurant purchasing agent reminds Claude of the amount left to spend this week. The code adds the reminder, sends the request, and strips it out on the following turn. Cache writes climb on every loop, and the team prefers not to enable beta features.

On the Claude API, the turn-scoped system message built for this pattern requires the `mid-conversation-system-clear-at-2026-08-21` beta. Without it, there is still a way to keep the prompt cache. Put the reminder in a text block placed after the `tool_result` blocks in the user message, and keep the earlier copies in the transcript:

```json
{"type": "text", "text": "Reminder: stay within this week's remaining spend."}
```

The deletion was the invalidator. Caching matches the prompt's prefix byte for byte, so leaving old reminders in place lets each previous request reappear unchanged at the start of the next.